# Review comments on a team runbook for auto mode denials

A teammate drafted these lines for engineers who use Claude Code in auto mode, in which a classifier reviews tool calls and blocks some of them:

> 1. Open **Recently blocked** in `/permissions` and approve the row if its description looks fine.
> 2. That tab is the only place to see the blocked command.
> 3. Our `PermissionDenied` hook strips the `Auto mode:` prefix from `reason` and treats `No reason provided` as empty.
> 4. Look up the rule with `claude auto-mode defaults --label '[Production Deploy]'`.

**Line 1.** Claude or the tool wrote the description, so reviewers should decide from the command or input, which shows below the list once the row is highlighted. Add that screen reader mode places every command and input before the list.

**Line 2.** The terminal's tab is one of three places. The tool call in the conversation also shows the command or URL, and `Ctrl+O` opens the transcript viewer if the call is shortened or folded into a summary line. A `PermissionDenied` hook is the third, and it receives the exact input as `tool_input`.

**Line 3.** Both assumptions are wrong. The `reason` a hook reads carries no `Auto mode:` prefix, and it holds text such as `Blocked by classifier` instead of `No reason provided`.

**Line 4.** Drop the brackets. In a notice such as `bash blocked by auto mode · /permissions · Auto mode: [Data Exfiltration]`, they enclose the name of what the classifier matched, and the command takes the bare name:

```bash
claude auto-mode defaults --label 'Production Deploy'
```

The lookup prints full wording only for rules built into Claude Code.